Turning off one tool and choosing a permission policy happen in different parts of the agent toolset in Claude Managed Agents (beta `managed-agents-2026-04-01`). A change to a single tool is written as an entry that names it, such as `{"name": "web_search", "enabled": false}`, and these entries are collected in the `configs` array. The policy `"permission_policy": {"type": "auto"}`, which lets a call pause for approval, goes in the `default_config` object. Both are members of the entry in the agent's `tools` array whose type is `agent_toolset_20260401`.